**Every tool call blocked on a Windows PC after updating Claude Desktop**

If all tool calls were refused on a Windows machine without Git for Windows, a Bash-style hook failing under PowerShell was a possible cause. Since v2.42304.0 (2026-10-15), a breaking change for third-party (3P) deployments made a failed `PreToolUse` hook block its call when it sets none of `shell`, `args`, or `onFailure`. The hook might come from a plugin, `managed-settings.json`, or the Windows policy registry value, possibly added by other software. Either install Git for Windows in the default location and quit and reopen Claude, or split the hook into `command` and `args`, including `"onFailure": "block"` where failure should still stop the call.